The option to offer Enterprise Frontier Safeguards (EFS) to your own Claude customers is a beta release. EFS places an eligible customer's safety data in a bucket that you or the customer holds. Its availability comes through the agreement that your company has with Anthropic, and two examples of such an agreement are the Commercial Terms of Service (https://www.anthropic.com/legal/commercial-terms) and the Service Specific Terms (https://www.anthropic.com/legal/service-specific-terms).